**Q: I've used interactive connectors in Claude before, and they only showed a little live preview. Did that change?**

Yes. Anthropic's Claude changelog announced that interactive connectors can now open the whole tool in Claude instead of a small live view. You get two layouts: the tool can sit beside your conversation, or it can take up the full screen. Once it is open, Claude can also make changes in it. The condition to keep in mind is that this works only where the connector supports it, so whether you can open a given tool in full depends on that particular connector.